Working alone on a creative-writing companion for children, Ifeoma wonders whether Anthropic offers any help making an API-based product suit a young audience. She hopes that such help would let her skip building her own protections.

Part of that hope is reasonable. Under its guidelines for organizations serving minors, Anthropic may make available technical measures intended to tailor product experiences for certain end users, minors included. One example is a child-safety system prompt, a set of instructions for the model aimed at keeping children safe. The rest of her hope does not hold. These technical measures are helpful but not infallible, and they should be used in conjunction with the organization's own safety features. Ifeoma should therefore still build protections that fit her writing companion, such as content filtering and a way to monitor and report issues, and combine them with whatever Anthropic supplies.